**`ToolError` as the driver's way to say no**

Imported from `anthropic.tools` in Python or `@anthropic-ai/sdk/helpers/beta/toolsets` in TypeScript, `ToolError` rejects a tool call that your driver can't carry out. The driver is the code you supply to operate the desktop for the beta computer toolset in the Claude SDKs. Don't count on the SDK to check a call's input. Inspect each field your method uses, then raise the error in Python or throw it in TypeScript. Its message goes to Claude, which can follow up with a corrected call.

```python
from anthropic.tools import ToolError

def require_text(text: str) -> None:
    if not text:
        raise ToolError("text is empty; send the key to press")
```